**Headers of `GET /v1/deployment_runs`**

`anthropic-version`, `anthropic-beta` and `anthropic-workspace-id` are the three optional headers that List Deployment Runs accepts. The endpoint is part of Managed Agents, in beta on the Claude API. `anthropic-version` and `anthropic-workspace-id` are strings, while `anthropic-beta` is an array of `AnthropicBeta` values. The request below sends the first two of the three along with a bearer token.

```bash
curl https://api.anthropic.com/v1/deployment_runs \
    -H 'anthropic-version: 2026-10-21' \
    -H 'anthropic-beta: managed-agents-2026-04-01' \
    -H "Authorization: Bearer $ANTHROPIC_API_KEY"
```